**Defaulting unknown cost to zero**

*Old habit: when a value is missing I fill in 0 so the column stays numeric. Fine for the cost column on my Claude API hillclimb results page, the one I build in addition to `report.html`?*

Break the habit here. In an eval hillclimb, each variant of the app gets a row that includes cost, and `$0` in that cell reads as a real figure. When you could not compute a cost, the page must say "not measured" and never `$0`. Have the script that generates the page treat a missing cost as its own case and print those words, even though the column then mixes text with numbers.